**Q: We're listing which Slack channels could move to "Start a thread session for every top-level message". Which ones do I cross off straight away?**

Cross off code channels and shared channels. That claude.ai option is the `thread` reply mode in the Claude Tag API, which is in beta for Claude Enterprise organizations only. It's never available in a code channel, meaning a channel that was started from another channel, its parent. It's also never available in a channel shared with another organization or across workspaces. Remove any channel in which Claude hasn't been used yet, too.

The remaining channels aren't guaranteed either, since `thread` might not be available to your organization at all. Sending `{"type": "thread"}` to a channel where the mode is unavailable returns `400`, unless that channel already stores `thread`.